**I declare three sites in `frameDomains` for my custom connector's MCP App. Can Claude allow just two of them?**

No. For a custom connector, meaning one that a user adds to Claude by URL, embedded-site origins are all or none. The view, which is one rendered instance of your app's UI, receives every origin that you declared in an accepted form, or it receives none of them. An entry written in a form that isn't accepted is treated as undeclared, so it isn't part of that set.

After `app.connect()` resolves, the view's script can read what Claude allowed:

```js
app.getHostCapabilities()?.sandbox?.csp?.frameDomains
```

Embedded sites for custom connectors are available only to a limited set of organizations, and not in every conversation.